**Forecasting a homework helper's autumn rush**

Traffic to a homework-help app triples when school starts. Its two engineers are estimating spend and throughput for a version that keeps each student's conversation in Message Threads, a Claude API feature, and they have reused last term's numbers unchanged.

Those numbers need revisiting, because using Message Threads has an effect on price and also on rate limits. Caching belongs in the same estimate: `cache_control` can be set on a thread. Since the price of a cache read differs by model, the forecast should use the figure for the model that the app calls, not one number for all.

One engineer was also about to hand-write the thread handling. SDK helpers for Message Threads are provided per language, so the first step is to find the helper for the language of their backend in the Message Threads documentation on platform.claude.com.